Effort defaults on the Claude API differ between the two Sonnet versions: Claude Sonnet 4.6 uses `high`, and Claude Sonnet 5.6 uses `medium`. Effort is the parameter that steers adaptive thinking, in which the model decides how much to think. Among the other current models, `medium` is also the default for Claude Opus 5.6 and Claude Haiku 5.5, while Claude Fable 5.2 keeps `high`.